An IT administrator, Gareth, is writing a Claude Code mod that shows colleagues which permission rules are in effect. His draft opens each configuration file separately and tries to work out which one wins.

The mods API, available to hooks as `$`, already does that work. `$.settings.read()` resolves to one object holding the settings from all sources in use, merged by precedence. Its top-level keys are those of a `settings.json` file, such as `permissions` and `hooks`. Passing `{ source }` returns one source's settings instead:

```javascript
const merged = await $.settings.read()
const managed = await $.settings.read({ source: 'policy' })
```

Gareth displays `merged.permissions` as the effective rules and uses `managed` to show what managed settings contribute. On a machine where that source holds no settings, the second call resolves to `{}`, so his mod should handle an empty object.